**Can someone show a minimal Python path guard for Claude's text editor tool?**

*My string checks on `path` feel flimsy.*

Use the built-in path utilities. In the Claude API text editor tool, `path` is untrusted model output, so canonicalize it with `pathlib.Path.resolve()` and test `.is_relative_to(root)` before touching any file:

```python
from pathlib import Path

root = Path("/srv/project").resolve()

def confine(path):
    target = (root / path).resolve()
    if not target.is_relative_to(root):
        raise ValueError("path escapes the project root")
    return target
```

Operate only on the returned `target`, and never pass the raw `path` to `open()`, `writeFile` or `unlink`. Reject every request that escapes the root through `..`, symlinks, absolute paths outside the root, or URL-encoded traversal such as `%2e%2e%2f`. The sketch above does no URL decoding, so add a rejection for the encoded form.